`agent_with_overrides` and `sessions.update()` are the two session-local mechanisms in Claude Managed Agents (beta) for departing from a stored agent's configuration. The first applies when a session is created and can replace `model`, `system`, `tools`, `mcp_servers` or `skills`. The second applies to an existing session in the `idle` status and, within the agent configuration, reaches only `agent.tools` and `agent.mcp_servers`. An agent is a persisted, versioned object, and neither mechanism modifies that object or produces a new version of it.